**Q: The GitLab connector shows up in our Claude Tag settings, but I want proof that real API calls succeed. What's a good end-to-end test?**

Go to a channel where GitLab applies and ask Claude to list the open issues in one of your GitLab projects. With access configured correctly, Claude returns the issues and doesn't prompt anyone for credentials. Agent Proxy injects the token on every API request to your GitLab host, at the network boundary outside the sandbox.

Choose a project that Claude's GitLab account is a member of, directly or through its group, since the role granted there determines which API calls succeed. Don't test with a clone: the connector is API-only, so cloning a private project or pushing to any project over HTTPS fails even when the setup is right.